**Q: Which Slack destinations won't accept a Claude Tag Bundle through the API? I was hoping to use a brand-new channel and a group DM.**

Both cases run into a limit of Attach Bundle, the endpoint in Anthropic's beta Organization API that attaches a Claude Tag Bundle to a Slack channel or a Slack workspace:

```http
POST /v1/organizations/claude_tag/bundles/{bundle_id}/targets
```

The channel or workspace must be set up before you make the call. Attaching never sets a channel up, so your new channel needs its setup finished first. The group direct message is ruled out entirely: a group direct message takes no Bundle, and an attempt to attach one to it returns 400.